A contributor to an open source library has five plugins enabled in his personal Claude Code settings. The repository he just cloned lists only one plugin in its `.claude/settings.json`, and he is about to copy his five into a local file, fearing the project's list will wipe them out.

No copying is needed. Claude Code combines `enabledPlugins`, the setting that says which plugins are on, key by key across its sources. For a given plugin id, the highest-precedence source that mentions the id supplies the value. A source that says nothing about an id leaves the lower-precedence value standing.

The project file outranks `~/.claude/settings.json`, but only for the id it names. His five entries remain in effect unless a stronger source lists them. The order, lowest first, is `--add-dir`, `user`, `project`, `local`, `flag`, `managed`.